**We have several organizations in claude.ai. Does each one get its own IDs for the items on the Security posture page? I was planning a lookup table per org.**

You don't need one table per organization. The items are called controls, and a control's identifier is identical for every organization, so `sso_enabled` names the same control everywhere.

A control is a single recommended setting or practice, with single sign-on as a typical case. Each one has both a display name and that identifier. A control can also carry two values: `current_value` holds the current value, and `desired_state` holds the recommended one. Not every control has them, so don't assume that both are present. An information-only control such as `allowed_invite_domains`, for instance, has no recommended value.